Before any modeling starts, Claude halts and asks a tooling designer to restart Fusion: a sketch has appeared in a document created moments ago.

This is the first of two integrity checks in the path C2 build (model from drawing) of Claude for Manufacturing's rfq-to-quote skill. Before building, Claude lists bodies and sketches, read-only. A fresh document lists none. Anything there means the add-in is replaying an earlier script, so the skill says to stop and ask the user to restart Fusion.

The second check comes after the build. Every new body and sketch must be one this step created, by name. Anything else is foreign geometry, and the step fails for that line. Claude then records both lists and tells the user to restart Fusion.